Contributors working on the pyvar codebase at github.com/fibtecltd/pyvar may need to understand how the project stores results. Architecture notes on that topic are packaged as a skill for Claude named `pyvar-arch-storage`. That skill is the only item listed under what's included in the Pyvar Arch Storage plugin on the Claude marketplace.